For a city parks department, an agent reviews inspection notes for every playground in parallel. The developer wants to mark each playground "result delivered" and has been using a quiet worker as the signal.

The workers are threads of a workflow run, created by dynamic workflows in Claude Managed Agents (beta, `managed-agents-2026-04-01`). A thread going quiet proves little, because a run's thread whose status is `idle` can still continue.

The dependable sign that a thread is done is its `session.thread_status_terminated` event on the primary stream. Even that has a gap: it doesn't reveal whether the thread returned a result. No event records the result a run's thread hands to the workflow. The label tied to `session.thread_status_terminated` should therefore read "done" and claim nothing about delivery, and a thread at `idle` should stay marked as unfinished.